A puzzle contest site has agents test entrants' solutions in sandboxes that hold the unreleased answers. The cluster's network policies deny outbound traffic, a web request from inside a sandbox fails as expected, and the developer marks the isolation test as passed.

That test misses one path. On Kubernetes, sandboxes in self-hosted Claude Managed Agents might be able to send data out in pings. The cause is the cluster's network plugin: some plugins let pings bypass network policies, so a policy that stops other traffic may not stop them. An entrant's code could then leak answers through ping traffic.

Because the outcome depends on which plugin the cluster runs, the upgrade to 0.20.0 should include a check that pings are blocked, separate from the check on web requests.